An MP4 from a Zoom bot's raw video typically comes from transcoding YUV420 frames with FFmpeg; the alternative is analysing them frame by frame in a computer-vision (CV) pipeline. WAV or FLAC files come from encoding PCM audio, which can instead feed streaming transcription. A mixed bot pipeline records raw data during the meeting and does its processing once the bot has left. These typical outputs are set out in the Zoom plugin's Meeting SDK Bot (Linux) guide.